**Mapping the claude.ai and Cowork settings to JSON fields**

A member writes "Keep answers brief and cite sources." under **Instructions for Claude** in claude.ai and may also fill in **Global instructions** in Cowork. These settings belong to the account, so any Claude Enterprise organization that includes the member reports the same wording. The Claude Compliance API's beta user preferences endpoint, available only for Claude Enterprise organizations, pairs them with a `user` object (`id`, `email_address`). The claude.ai text arrives as `conversation_preferences` and the Cowork text as `cowork_global_instructions`.